A developer at a museum uses Claude to move exhibit pages from an old website to a new one. The job has many stages, and midway through a long session she has to scroll back and keep a tally on paper to work out what is finished.

Agent Skills cover this with a checklist. A Skill is a folder of instructions whose main file is `SKILL.md`. For a particularly complex workflow, it can provide a checklist that Claude copies into its response and checks off as it progresses.

The list serves two readers. It helps Claude track its position in a multistep workflow, and it lets the developer see progress in the response itself. To set it up, she writes the migration stages as unchecked items in the Skill, with an instruction above them such as "Copy this checklist and check off items as you complete them:".